A market research firm copies its settings from self-hosted Claude Managed Agents 0.15.0 into release 0.20.0 for a trial run, and the server for its survey-analysis agents refuses to start. Among the copied settings is `inference.attribution`.

That line is enough to cause the failure. Releases after 0.15.0 don't start if `inference.attribution` is set, and the same holds for `CMA_INFERENCE__ATTRIBUTION`. The fix is to delete the setting, so the firm should look for both spellings in its configuration and remove whichever it finds before starting the new release.

On releases after 0.15.0, every model call to the Claude API includes session, agent, and environment IDs. This change applies to any deployment upgrading from 0.15.0 or earlier that has either form of the setting.